# How to let Claude use sites that require sign-in (Claude Desktop on 3P)

Three managed-configuration keys help with authenticated sites in the built-in browser of Claude Desktop on 3P (third-party deployments). None is available in the Admin Console.

**1. Bring over existing sessions.** Set `builtinBrowserDataImportEnabled` (boolean, since 20.12914.0) to let users import another browser's cookies. Each user confirms the import on their computer and picks the browser and the sites. Claude can then act on those sites as the signed-in user, under the same site policy and safety check. Chrome-based browsers also hand over the chosen sites' saved data, and Windows can import only Firefox cookies. Switching the key off later leaves imported cookies until they expire or the user clears the browser's data.

**2. Handle one-time codes.** Set `builtinBrowserSignInCodesEnabled` (boolean, since 20.10192.0) so that Claude can find a code in a connected app, such as email, and offer it for approval. It covers Claude in Chrome as well. No code is offered at known banks or payment sites, or at the sign-in services of Google, Apple, Microsoft, Okta, Auth0 and GitHub. Typing the code by hand always works. A found code remains in the chat and in logs that hold it.

```json
{
  "builtinBrowserDataImportEnabled": true,
  "builtinBrowserSignInCodesEnabled": true
}
```

**3. Supply client certificates.** List sites in `builtinBrowserClientCertificateHosts` (string array, since 5.11492.0; unset means none). A listed site that asks in the browser or a preview pane receives the first matching certificate from the device's store with no prompt. Unlisted sites receive none, and these panes send no background requests to a host you declared unless an entry names it. Deliver the key through machine-wide device management and restart the app. A bootstrap server's value is ignored, and one from per-user Windows policy or the local configuration file is shown but not applied.